Say a risk detection check starts at 2:00 AM and the self-hosted Claude Managed Agents server crashes an hour later. The interrupted check holds back new checks until 10:00 PM, because its 20 hours count from the start time and not from the crash. Switching the feature off and on again makes no difference. The log text that can accompany this state is `waits for an open run`.